Owen, a freelancer delivering a video bot to a cooking school, wants the entry point laid out start to finish, with call details kept in a file that staff can edit.

In the Zoom plugin's Windows example for the Zoom Video SDK (Anthropic's knowledge-work-plugins repository), `main()` first calls `CoInitialize(NULL)`, because COM is required for some SDK features. It then loads `config.json`, initializes the SDK, joins the session and runs the Windows message loop. It ends with `Cleanup()` and `CoUninitialize()`. A failure in loading, initializing or joining returns 1.

The config loader reads four keys:

```cpp
std::string jwt = config["jwt"].asString();
std::string sessionName = config["session_name"].asString();
std::string password = config.get("password", "").asString();
std::string userName = config.get("user_name", "Bot").asString();
```

`password` defaults to an empty string and `user_name` defaults to "Bot". The keys `jwt` and `session_name` are read without a default argument.